**A Conversation About Honest Numbers in a Claude API Cost Report**

Ines had drafted her first report from the `/claude-api cost-optimize` workflow and asked Daniel to look it over.

"Where did these per-model prices come from?" he asked.

"I know them by heart."

"Fetch Anthropic's live Pricing page and use that. Remembered rates are never acceptable here. You need that page and the platform guide 'Optimizing for cost and intelligence' before you size any saving."

She pointed at her caching change. The owner had approved measurement runs for it, and she had written only that cost went down.

"For a change you applied and measured, give expected cost per task against measured cost per task," Daniel said. "Then state whether the pass rate held."

"The owner didn't approve runs for the batching change."

"So it remains a proposal, and it carries its expected savings and its published quality cost. Your lower `effort` setting gets the same treatment for another reason. It's a tradeoff lever, meaning that it exchanges cost for intelligence, and it still needs an eval."

"The workflow has a minimal eval recipe. What if the owner wants more?"

"Name `/claude-api build-eval` as the eval prerequisite in your next steps. It builds a fuller eval than the minimal recipe."

Ines had one more worry. A second service was already lean, and no lever had cleared the ranking floor. She had been hunting for something to list.

"Write 'no changes recommended' and stop there," he said. "The workflow counts that as a successful outcome, and manufacturing a lever is exactly what it tells you to avoid."